An email signed "Claude onboarding" reaches the developer of a landscaping quote generator. It lists an application name and ID to register in Azure so that Anthropic can use the firm's own encryption key.

Those emailed values should be ignored. For customer-managed encryption keys (CMEK) with Azure Key Vault, on Claude Platform or Claude Enterprise, there is one Anthropic identity to trust: the multitenant application named `anthropic-cmek-client-us`, with client ID `8635ae1a-3e5d-44e8-a4ed-e0f614466f87`. A client ID or name sent by email or chat is never the one to use. To make the application available in the firm's Entra tenant, create its service principal from the Azure CLI or Cloud Shell:

```bash
az ad sp create --id 8635ae1a-3e5d-44e8-a4ed-e0f614466f87
```

Running this takes Application Administrator, Cloud Application Administrator, or an equivalent custom role.